# Design note: managed values for checkpointing and idle compaction

This note describes what developers experience when an organization's managed settings for Claude Code contain the following:

```json
{
  "fileCheckpointingEnabled": false,
  "idleCompaction": false
}
```

**Checkpointing.** `fileCheckpointingEnabled` is a Boolean, `true` unless changed, that has Claude Code snapshot the files Claude edits so `/rewind` can bring them back. Any settings file may hold it, but the managed copy has a reach that the others lack. Non-interactive `-p` runs and Agent SDK sessions normally disregard the key. A `false` in managed settings is the single exception, and it keeps checkpointing off in those sessions on Claude Code v2.1.331 or later.

Automation owners need to know this. They turn checkpointing on with the Agent SDK's `enableFileCheckpointing` option, or with `CLAUDE_CODE_ENABLE_SDK_FILE_CHECKPOINTING=true` in a bare `-p` run. On v2.1.331 or later, neither method works while the managed `false` is in place.

The per-session variable `CLAUDE_CODE_DISABLE_FILE_CHECKPOINTING` is no workaround either. It turns checkpointing off, and once either it or the key has done so, the other cannot reverse that.

**Idle compaction.** `idleCompaction` controls whether long conversations left unattended get compacted into a summary. A managed value overrides user settings, which is one reason the **Idle compaction** row can be missing from `/config` on v2.1.302 or later. The key then has to be changed in managed settings. Support staff should rule out the other causes: the `--settings` flag or a project or local file setting the key, or, before v2.1.314, an inability to fetch feature flags from Anthropic, in which case idle compaction doesn't run.